Cutting off proxied requests, fetched pages and plain HTTP traffic to one host in Claude Tag takes two settings when Anthropic hosts the environment. The environment itself must not allow the host, because its network access setting decides what the fetch tool and plain HTTP requests can reach. Requests going through Agent Proxy are handled by the other setting, a block entry in a Bundle. Claude Enterprise organizations create that entry with the beta Claude Tag API, and it cannot substitute for the environment restriction.